# Decision guide: does Claude Code need ZDR for BAA coverage?

A Business Associate Agreement (BAA) can cover Claude Code by two routes on Claude for Enterprise. One relies on a HIPAA configuration. The other relies on Zero Data Retention (ZDR), under which Anthropic does not retain the prompts and responses of Claude Code inference calls, except where needed to comply with law or combat misuse.

**Has the organization enabled HIPAA and had a HIPAA configuration applied?**

- *Yes.* Once either the unified HIPAA configuration or the earlier (local mode) one is applied, local sessions in the Claude Code CLI and in the Code tab of Claude Desktop can come under the BAA without ZDR.
- *No.* Without the HIPAA configuration, ZDR is still required for BAA coverage of Claude Code.

**If ZDR is the route, where is Claude deployed?**

- *Anthropic's direct platform.* ZDR for Claude Code on Claude for Enterprise applies here and nowhere else. It is limited to qualified accounts and must be enabled by Anthropic.
- *Amazon Bedrock, Google Cloud's Agent Platform, or Microsoft Foundry.* Look to that platform's own data retention policies instead.

**Which models does ZDR cover?**

Every model that is available to the ZDR organization is covered when it is called through Claude Code. Availability is the limiting condition, because some models require data retention by default. Claude Fable 5.2, Fable 5.1, and Fable 5 are examples, and the Covered Models policies decide whether a ZDR organization can use them.